**Q: Finance wants a bot that adjusts Claude Tag spend limits each month. Which Claude Tag API endpoint should it call?**

There isn't one. Claude Tag spend limits are managed in claude.ai, so that monthly adjustment can't run through the Claude Tag API, which is in beta for Claude Enterprise organizations only.

While you're scoping the bot, rule out two other jobs that also stay in claude.ai. Deleting a Claude Tag Bundle is done there. So is changing any Claude Tag setting that isn't one of the API's six settings. These three aren't the whole list: connecting or disconnecting a Slack workspace or Enterprise Grid, and changing the organization's Slack defaults, are claude.ai tasks as well.